**Taking access away on Claude Platform: one person or a whole workspace**

An organization can withdraw access at two scales, and the scales carry different risks. A workspace here means a division of the organization that holds its own members and API keys.

Removing a person is the narrow action. It happens on the Members page of the Claude Console, `platform.claude.com/settings/members`, through the three-dot **More actions** menu at the end of the member's row. The admin selects **Remove member** and confirms with **Remove**. The reach of that command comes from the **Workspace** dropdown. A selected workspace means removal from that workspace, while **All** means removal from the organization.

Two groups fall outside workspace removal. Organization admins and organization billing members receive workspace access automatically, and they can't be removed from a workspace while they hold those organization roles.

Archiving is the broad action, and it is permanent. All Developer API keys created for the workspace are archived within seconds. A key scoped to the organization can't act in the archived workspace afterward. The Admin API offers the same operation, shown here with the Python SDK and an Admin API key in `ANTHROPIC_API_KEY`:

```python
client = anthropic.Anthropic()

workspace = client.organization.workspaces.archive("wrkspc_01JwQvzr7rXLA5AGx3HKfFUJ")

print(f"archived_at: {workspace.archived_at}")
```

One workspace has a wider consequence. Anthropic creates the Claude Code workspace automatically when a member first signs in to Claude Code with a Console account. If it is archived, members of the organization can no longer sign in to Claude Code through Console billing.